**Onboarding a large existing customer base to Claude's per-customer IDs**

Before registering many existing customers at once, a platform built on Claude should get in touch with its account team. The total count is not the obstacle, since an organization may hold as many profiles as it needs. The constraint is a rate limit on creation. This applies to user profiles, the opaque identifiers that a platform sets up one per end customer.